**Respond in all channels**

**Respond in all channels** is a Claude Tag switch at the top of the **General** tab on the **Slack** page, which sets the default for every Slack workspace and channel. When it's off, Claude is off in channels, with one exception: Claude keeps working wherever the channel's own enable switch, or its workspace's, is on. Direct messages from members who have connected a Claude account aren't affected. The switch appears on the Enterprise plan and in some Team organizations.